Amara writes the internal tooling guide for a logistics company's developers. Several of them have started seeing charts in their terminal sessions, and she wants to record which component produces those pictures and where it comes from.

The component is easel, a mod built into Claude Code. Easel draws the charts that Claude Code shows in the terminal, and there are two occasions for them: a user asks Claude Code for a chart, or a Model Context Protocol (MCP) server returns metrics results and a chart appears underneath. Anthropic's changelog introduced easel as new on November 20, 2026. Amara's guide can also note the conditions: easel and its charts are available in Claude Code 2.1.330, on macOS and Linux, for Pro and Max plans and eligible Team and Enterprise plans.